**Q: I wrote a test that clears all credentials and expects my handler for a Claude API 401 to fire. It never does, using the Anthropic Python SDK. Why not?**

No 401 is ever produced in that scenario. When no credential is configured, the Anthropic Python SDK fails before sending the request, and the TypeScript SDK does the same. A 401 `authentication_error` is a response from the API, and a request that was never sent has no response to catch.

Treat "no credential configured" as a separate failure path from "the API rejected my credential." The 401 handler covers cases where a request does go out, such as a key with an invalid format or one that was revoked or deleted. To supply a credential, set `ANTHROPIC_API_KEY`, or run `ant auth login` and leave the client constructor empty.